# Pre-send checklist for Messages API requests with async tools

Run through these checks before sending a Claude Messages API request that uses async tools, meaning one that has the wait tool, a running result (`status: "running"`) or a late result (one sent after a call's first result). Each check prevents a 400 `invalid_request_error`.

- [ ] **Every call has an answer, placed first.** List the `tool_use` blocks in each response from Claude. The next message must hold a `tool_result` for each one before any text or other content. Count the wait call. A miss returns `` `tool_use` ids were found without `tool_result` blocks immediately after ``.

- [ ] **No progress update is followed directly by another result for its call.** A progress update is a late result that is still running. If a newer result sits behind it with no response from Claude in between, merge them into one block with the output of both and the newer result's `status`. Otherwise the request fails with `each tool_use must have a single result`.

- [ ] **Nothing follows a final result.** When the older of two adjacent results is final, drop the newer one.

- [ ] **Tools that can return `tool_reference` blocks are answered once.** Let the tool finish, then send one final result with only those blocks. Mixed content in a final result returns `cannot be mixed with other content`. In a running or late result, the error is ``a `tool_result` that holds a `tool_reference` block`` instead, and it applies even when the reference is the only block.

- [ ] **Failures say what went wrong.** A result with `status: "failed"` or `is_error: true` needs non-empty `content`, or the API returns ``content cannot be empty if `is_error` is true``.

These requests must also go outside batch processing, which doesn't support async tools.